**Q: Our users watch long Claude answers crawl onto the screen. I heard there's a free switch that makes any model generate faster. Is that right?**

The feature exists, but two parts of what you heard are wrong. It is called fast mode on Claude Platform, and it delivers up to 2.5 times more output tokens per second. First correction: fast mode is not free, since it comes at premium pricing. Second correction: it works on supported models only, so confirm that the model you use is among them. Also read 2.5 times as a ceiling, because the figure is "up to" that rate. The gain is in output speed, which is the thing your users notice during long answers.